Some turns begin on Claude Code's own initiative, a resume being one example, and messages sent by the application can be picked up while such a turn is under way. From release 0.3.265 of the Claude Agent SDK for TypeScript, those picked-up messages were named on the self-started turn's first reply and on its result. An application looking for them reads `user_message_uuid` and `user_message_uuids`, the same pair of fields used on ordinary turns.